**Q: My understanding is that `dontAsk` in Claude Code means "don't ask, just do it." A colleague says it's the opposite and that it blocks absolutely everything unapproved. Who's right?**

Your colleague is closer. The `dontAsk` permission mode auto-denies every tool call that would otherwise show you a permission prompt, so the missing prompt ends in a denial and not in an approval.

"Absolutely everything" goes too far if you have mods installed, though. A mod you installed can still approve some of the calls that `dontAsk` would deny. There is a second gap: don't rely on `dontAsk` to stop a tool call that a mod makes itself.